**`disableReceiver: true` in Zoom Rivet**

The Zoom Rivet setting

```
disableReceiver: true
```

turns off the receiver, and it disables OAuth flow behavior as well. That is the explanation given by the Rivet troubleshooting guide in the partner-built Zoom plugin (Anthropic's knowledge-work-plugins repository) under the heading "API-only mode confusion". The symptom the guide describes is that OAuth expectations fail when the receiver is disabled, so an API-only app configured this way should not be expected to run the OAuth flow.